**Q: What front-end conventions does the Customer Support Agent quickstart follow? I want my new component to match the rest.**

The Customer Support Agent is a project in the anthropics/claude-quickstarts repository that shows an AI-assisted support system with access to a knowledge base. The repository's CLAUDE.md development guide sets four code style rules for it. TypeScript is written in strict mode with proper interfaces. Components are function components that use React hooks. Formatting follows the ESLint Next.js configuration. UI components come from the shadcn/ui library. To match, write your component as a function with hooks, describe its types with interfaces, and build its visual pieces from shadcn/ui. The project's linter runs with `npm run lint`.